A wedding-planning service keeps a checklist for its vendor shortlists and wants the agent's document held to it automatically. The developer has the checklist as plain text and needs to know where it goes.

In Claude Managed Agents, an outcome pairs a deliverable with a rubric that the harness grades each iteration against. The TypeScript SDK sends it as a `user.define_outcome` event, with the rubric text passed as a string in `content`:

```typescript
const RUBRIC = `- Output is a single shortlist.md in /mnt/session/outputs/
- Includes a table with one row per vendor
- No placeholder text or empty sections remain
`;

await client.beta.sessions.events.send(session.id, {
  events: [
    {
      type: "user.define_outcome",
      description: "Write a vendor shortlist as shortlist.md",
      rubric: { type: "text", content: RUBRIC },
      max_iterations: 5,
    },
  ],
});
```

`description` states the job, and the optional `max_iterations` defaults to 3 with a maximum of 20. This event replaces `user.message` as the kickoff, so do not send both.